**What happens when an MCP prompt runs in Claude Code**

An MCP prompt is a saved message on an MCP server, and running one in Claude Code sets off a short sequence. The server calls the prompt function with the arguments the person gave, such as `book_team_meeting` with the date `2027-03-01`. The function returns the message text, and Claude Code places it in the conversation as if the person had typed it. From there, Claude can call the server's tools, for example `find_available_rooms` and `book_room`, to find and book the room.